An administrator at a retail chain limited Claude Code to a short list of models using `availableModels`. Later she noticed that people who left the `/model` picker on **Default** were running a model she never listed.

That gap is expected. The allowlist limits the models people can name, but with the default prefix matching, **Default** can still resolve to something outside it. The Boolean `enforceAvailableModels` closes the gap. It is `false` by default, and setting it to `true` makes a non-empty list apply to **Default** too.

```json
{
  "availableModels": ["sonnet", "haiku"],
  "enforceAvailableModels": true
}
```

The key does nothing if `availableModels` is unset or empty, and it requires Claude Code v2.1.175 or later. If her organization deploys any managed settings, it must go there. Claude apps gateway sessions are handled by separate guidance.